Organization webhook endpoints on the Claude API, a beta feature managed through the Admin API under `/v1/organizations/webhooks`, are URLs where Anthropic sends events about your organization. Anthropic keeps these endpoints in the organization's default workspace. When that workspace uses a customer-managed encryption key, the key protects three values of an endpoint: its `name`, its `description`, and its signing secret. The remaining fields, `url` among them, are not encrypted with your key.